The setup component of an MCP tunnel install in Claude Enterprise stores two values the first time it runs: the tunnel domain and the tunnel ID. It has no way to check the domain. When either stored value turns out to be wrong, the correction follows a fixed sequence: edit the value without deploying it, get credentials for the correct tunnel if they are needed, and then deploy the correct value. These steps must be done in that order.